To judge whether a bond is rich or cheap (overpriced or underpriced), a user of the LSEG plugin for Claude can run three steps in sequence. The bond is priced, its spread is broken into G-spread (measured against government bonds), credit spread and residual, and a stress test follows across rate scenarios. The plugin's marketplace listing calls this workflow Bond Relative Value.